AWS linking in Anthropic's Verification Portal includes a question of its own. You enter the account's 12-digit ID, click **Next**, and answer **Which kind of AWS account is this?** The portal shows the setup for that account, which gives Anthropic a role named `AnthropicVerification`. That role has a single permission: it can read its own definition.